`IZoomVideoSDKCanvas` is the video/share canvas of the Zoom Video SDK for Linux. The Linux API reference in the Zoom plugin, a partner-built Claude plugin in the anthropics/knowledge-work-plugins repository, lists it under Canvas & Actions with two other classes. `IZoomVideoSDKShareAction` is described as the share action, and `IMonitorListBuilder` is described as the monitor list builder.